Two pieces of metadata are all that a Claude skill must declare. One identifies the skill uniquely, using lowercase letters and hyphens in place of spaces; the other explains completely what the skill does and when it should be used. They are the `name` and `description` fields, placed in the YAML frontmatter of `SKILL.md`:

```markdown
---
name: my-skill-name
description: A clear description of what this skill does and when to use it
---
```

Anthropic documents this requirement in its anthropics/skills repository.